Halfway through a session, Marco realizes the bug involves a second repository and brings it in with `/add-dir`. Each time, he then has to remember to install that repository's dependencies himself.

Claude Code can do the preparation through the DirectoryAdded hook event. Hooks are handlers, such as shell commands, that Claude Code runs automatically at set points. DirectoryAdded runs after a working directory is added mid-session, either with the `/add-dir` command or when an SDK client sends the `register_repo_root` control request. Preparing a newly added repository is its intended use. Marco points it at his install script:

```json
{
  "hooks": {
    "DirectoryAdded": [
      {
        "hooks": [
          { "type": "command", "command": "/path/to/install-deps.sh" }
        ]
      }
    ]
  }
}
```

The event covers mid-session additions only; directories passed with the `--add-dir` startup flag don't trigger it.